# Spotting an idle plugin in Claude Code

A Claude Code user who wonders whether an installed plugin still sees use can check on their own machine. After at least 14 days and 10 sessions with no use, an enabled marketplace plugin they installed themselves is grouped with other idle plugins, and its details give the time it was last used. That grouping lives in `/plugin`, on the **Installed** tab, under the heading **Not used recently**. If the heading and the last-used time are both missing, the organization may have set `strictKnownMarketplaces`, which suppresses them.